"The host is on our list and the key is good, so why is it refused?" That is the question from a developer whose recipe-translation agent runs a script that contacts Claude from inside its cloud sandbox.

In Claude Managed Agents (beta), cloud sandboxes with `limited` networking are subject to Claude API restrictions. They apply when two things are true: the `allowed_hosts` setting lets sandbox code reach `api.anthropic.com`, and that code calls the Claude API. The setting is spelled `allowedHosts` in the Java and PHP SDKs and `AllowedHosts` in the C# and Go SDKs.

Allowing the host lets the request reach the API, but the API can still reject it, even with a valid key. The developer should stop editing the host list, check whether the call is a restricted one, and if so move it out of the sandbox.